## Accepting several files, or none, from Claude

A connector tool that takes multiple files from Claude declares an array and uses the file object as its `items`, with the marker on that inner object:

```json
"files": {
  "type": "array",
  "items": {
    "type": "object",
    "x-mcp-file": { "accept": ["application/pdf"], "maxSize": 52428800 },
    "properties": {
      "id": { "type": "string", "minLength": 1, "maxLength": 128 },
      "name": { "type": "string" },
      "mimeType": { "type": "string" },
      "size": { "type": "integer", "minimum": 0 },
      "digest": {
        "type": "object",
        "properties": {
          "algorithm": { "const": "sha-256" },
          "value": { "type": "string" }
        },
        "required": ["algorithm", "value"]
      }
    },
    "required": ["id", "mimeType", "size"]
  }
}
```

If the file may be absent, combine the object with `{"type": "null"}` in an `anyOf`. If the MCP server verifies the digest, put `digest` in the object's `required`. These are the three file argument variations that work with Claude under the experimental `io.modelcontextprotocol/files` extension, provided that the file object itself carries `x-mcp-file`.